One half of a simulation company's pipeline calls Amazon Bedrock, and the other half calls Amazon Bedrock (bedrock-runtime). Both generate long physics-engine source files that get cut off, and the team wants the same Claude Mythos model in both halves, able to carry on after a cutoff.

Resumable Messages handle the continuation. In this beta, which requires `resumption-2026-10-08`, the API can pause a long turn and return a resumption token for the next request.

Claude Mythos 5.1 is the only Claude Mythos model that has the feature on both. Amazon Bedrock pairs it with Claude Mythos 5, and bedrock-runtime pairs it with Claude Mythos 5.2, so 5.1 is the overlap. On bedrock-runtime, the pipeline has to call InvokeModel, because Converse isn't supported for this feature. Neither option offers Resumable Messages in AWS GovCloud.